# Four Outreach Sequences Compared

A sequence is a first outreach message plus the follow-ups that come after it. The `outreach-composer` skill in Anthropic's Small Business plugin sets a default length and time span for four scenarios, and points Claude to `reference/sequence_patterns.md` for the structure of each.

| Scenario | Messages | Time span |
|---|---|---|
| Cold outreach | 4 | 3 weeks |
| Warm or referral | 3 | 2 weeks |
| Post-meeting follow-up | 2 | 10 days |
| Re-engagement of a quiet customer | 3 | 4 weeks |

Cold outreach has the most messages. The post-meeting follow-up is the shortest on both counts, with two messages across 10 days. Warm or referral outreach and re-engagement both use three messages, but re-engagement spreads them over four weeks, twice the span of the warm sequence and the longest of the four.

Two rules hold across all of these scenarios.

The first concerns content. Each message has to add something new, and the skill names four ways to give a touch a fresh reason to exist: a different angle, a relevant result, a genuinely useful piece of information, or a clean close-out. A follow-up whose whole content is "just bumping this" trains people to ignore the sender.

The second concerns length. The opening message is kept under 120 words. The skill ties this limit to the audience: small business owners in this segment sell to people who read email on their phone between jobs.